If a reply from Claude seems mistaken, looking at the reasoning behind it can expose a logical error or a bad assumption. Claude's thinking feature makes this possible: with the following display value, the `thinking` blocks hold a summary of the reasoning for inspection.

```text
display: "summarized"
```

Reading those summaries to examine a suspect answer is called chain-of-thought verification, one of the advanced ways to address hallucinations (false or context-inconsistent output).